**When "Importing a claude.ai export needs a newer version of this app" persists**

"Importing a claude.ai export needs a newer version of this app", a message on Claude Desktop on third-party (3P) versions before 4.23118.0, may remain after you sent a message to trigger the Claude CLI binary download. In that case, ask your administrator to follow the "Workspace or Claude CLI fails to download" troubleshooting. The earlier version of the binary should stay in place, because your conversations run on it until the download succeeds.